A budget of 300 requests per minute covers every `GET` and validation request in Anthropic's Plugins API together, so calls to one such endpoint draw on the same allowance as calls to another. It is counted per organization, namely the one where the key was created, or the parent organization for a key that has none of its own. A Claude Enterprise script that pages through List Plugin Installation Settings (`GET /v1/organizations/plugins/{plugin_id}/installation_settings`) is subject to this shared rate limit.